**I've worked with QuickBooks reports for a while, and I take it business-pulse avoids reading totals off the summary object. Have I got that right?**

Yes, you have. Among the things the business-pulse skill in Anthropic's small-business plugin tells Claude not to do is this: "Do not trust a QuickBooks summary object." Three kinds of figure are named. Expenses, margin and AP (accounts payable) aging buckets should come from the report rows or from the detail call instead. The skill points to the plugin's shared file `shared/quickbooks-report-traps.md` for this rule, referring to it by the relative path `../../shared/quickbooks-report-traps.md`.